To run Claude Code in a CI pipeline or another automated job against Claude Platform on AWS, the Anthropic-operated Claude API with AWS authentication and billing, let the AWS credential chain discover the runner's identity by itself. Two things make that work for SigV4 authentication. The runner is given an IAM role that is permitted to invoke the Anthropic service, and the environment variable `AWS_REGION` is set, for example with `export AWS_REGION=us-east-1`.